**Is changing `guest_policy` safe while people are working with Claude?**

*Q: I'm about to adjust the guest setting for Claude in Slack in the middle of the workday. What does it do exactly, and could anyone notice?*

A: They could. The Claude Tag guest policy, `guest_policy` in the Claude Tag API, sets what Claude does while a Slack guest is present. Changing it can end sessions that Claude is currently running. How far that reaches depends on where you make the change. On a channel, the sessions at risk are the ones in that channel. On a workspace, they are the ones in the channels that inherit the workspace's policy. The Claude Tag API is a beta feature for Claude Enterprise organizations only.